Removing a developer from Claude Code managed through the Enterprise Admin Console takes three steps, done in order. First, the administrator removes the developer's access to the organization's provider or gateway, because removal from the organization doesn't change that access. Second, the administrator asks the developer to run `claude auth logout` in their terminal, and moves on if the developer can't run it. Third, the administrator removes the developer from the organization.